`disableDesktopLocalSessions` is a setting in Claude Code's `managed-settings.json`, added for third-party (3P) deployments in Claude Desktop v1.37937.0 (2026-08-25). It turns off Code sessions that run on the device itself, so the Code tab offers only remote environments such as SSH. In the environment menu, Local appears greyed out with the explanation "Disabled by your organization".